**In our Security posture check on the Compliance API, we close a missing-activity placeholder the first day its attestation disappears from the response. That's right, isn't it?**

One day is too early. A row 10 placeholder, which stands in for an attestation that the endpoint showed with no matching activity in your SIEM, resolves when two runs in a row do not show the attestation. Should the attestation show again, reopen that same placeholder.

Flag the resolution for review unless one of these holds: a newer stored activity for the control explains it, an unresolved row 10 mismatch for the control explains it, or both runs show the `status` `descriptive`.